To save time, a developer at an architecture firm wrote a script that asks the registry which digests exist and verifies whatever comes back. The signature check passes, so she believes that her project-archive integration is getting the intended release.

A pass doesn't prove that for an MCP tunnel in Claude Enterprise, because older signed releases also satisfy the signature check. The chart version and the three digests should come from the MCP tunnel releases page and not from the registry. The digests identify the Helm chart, the `tunnel-gateway` image, and the `tunnel-client` image, and each starts with `sha256:`.

She uses those values in the cosign commands and in later build steps. The releases page also matters if the signing identity changes, since it then gives the new value for cosign's `--certificate-identity-regexp` flag.